Claude Desktop 18.19841.0 changed how app-behavior keys, such as update, restart and proxy settings, are resolved; earlier versions ignored other sources for most of them as one group. Before updating a device whose profile sets only app-behavior keys, an administrator checks what the local configuration, the bootstrap server and the Enterprise Admin Console set for the app-behavior keys that the profile leaves out. A value that was ignored before can apply from the first launch after the update. Setting a key in the profile stops every other source from changing it.